**Keeping a Zoom RTMS transcript in one language**

To hold Zoom RTMS transcription to a single language, the transcript media handshake has to turn Language Identification off explicitly, since omitting the switch lets RTMS change languages automatically. The Zoom plugin's rtms skill, in Anthropic's knowledge-work-plugins repository, states in its data types reference that RTMS then remains on the requested language, given in `src_language`, with no auto-switching. The setting that produces this is the boolean `enable_lid` with the value `false`:

```
enable_lid: false
```